**Self-check: five true-or-false items on EFS customer-owned storage in Amazon S3**

These items concern Enterprise Frontier Safeguards (EFS, beta) with an Amazon S3 bucket in your own AWS account. `ReviewExpiryDays` (`review_expiry_days` in Terraform) sets how many days pass before Safety Case files and your team's responses expire.

**1. Deleting one of these files removes it from the bucket immediately.**
False. A deleted file, like an expired or replaced one, remains as an earlier version for the configured number of days again. For a summary the limit is 3 days. Immediate removal requires deleting all of the file's versions.

**2. A review in progress holds off expiry.**
False. The file expires anyway, and that is the reason to talk to your Anthropic account team before choosing a low number.

**3. Terraform needs `review_expiry_days` only on the first apply.**
False. Each apply needs it, and one that leaves it out resets the value to the default, 2,555 days.

**4. The setup's roles can't decrypt by calling AWS KMS directly.**
True. `kms:Decrypt` and `kms:GenerateDataKey` carry the `kms:ViaService` condition for Amazon S3 in the bucket's region, so encryption and decryption with the key go through Amazon S3 only. Every KMS permission that the roles hold is also limited to the key that the setup file creates for the bucket.

**5. The Claude Console's Test setup check exercises every role.**
False. It skips the `review` role. A passing result doesn't confirm that an AWS organization policy exception includes Anthropic's `anthropic-review-broker-` roles.